To try two approaches side by side while keeping the original thread, a scientist can fork a session at any point in Anthropic's Claude Science. Smaller revisions, like dropping gridlines, switching to a colorblind-safe palette, or rerunning without outliers, are requested in ordinary words or by clicking a figure and annotating it. The change is made in the exact code behind the artifact instead of through regeneration, and Claude Science keeps each version along with its provenance.